A fleet-maintenance dashboard is changing hosts, from Microsoft Foundry to AWS, and its developer wonders whether the string that names the model must change too.

It depends on which AWS route is chosen. Claude Fable 5.1 runs on seven platforms, and five of them use the plain ID `claude-fable-5-1`: the Claude API, Microsoft Foundry, Claude Platform on AWS, Claude Models on Google Cloud (Google managed) and Claude Models on Google Cloud (Anthropic managed). The two Bedrock options use longer IDs:

| Destination | Model ID |
| :---- | :---- |
| Claude Platform on AWS | `claude-fable-5-1` |
| Amazon Bedrock | `anthropic.claude-fable-5-1` |
| Amazon Bedrock (bedrock-runtime) | `global.anthropic.claude-fable-5-1` |

Choosing Claude Platform on AWS therefore leaves the dashboard's model ID as it was on Microsoft Foundry, while either Bedrock option calls for the prefixed form.